**Worked count: the 24 tools of Botify MCP**

The Claude marketplace listing for Botify MCP, a plugin that brings Botify data into Claude, names 24 tools. Sorting them by name prefix produces three families and a remainder, and the sizes of the groups add up to the total.

*Step 1: names that begin with `google_`.* There are seven: `google_ads_keyword_suggestions`, `google_ai_mode`, `google_knowledge_graph`, `google_people_also_ask`, `google_serp`, `google_trends` and `google_url_inspection`. This is the largest family that shares a prefix. The running total is 7.

*Step 2: names that begin with `html_`.* Five tools belong here: `html_code_executor`, `html_fetch`, `html_grep`, `html_pageworkers_preview` and `html_structured_data`. The running total is 12.

*Step 3: names that begin with `batch_`.* The batch family has four members: `batch_cancel`, `batch_run`, `batch_sample` and `batch_status`. The running total is 16.

*Step 4: everything else.* Eight tools carry none of the three prefixes. They are `action_board`, `agentic_catalog_sources`, `ai_gateway`, `ai_visibility_campaigns_list`, `botify_config`, `calculator`, `get_credit_usage` and `knowledge`. The running total is 24.

The sum is 7 + 5 + 4 + 8 = 24. Two-thirds of Botify MCP's tools, 16 of the 24, fall into the Google, HTML or batch families. In alphabetical order, the list opens with `action_board` and closes with `knowledge`.